# Lab exercise: stream a generated file and verify it in Python

**Setup.** You need a Compliance Access Key with the `read:compliance_user_data` scope for a Claude Enterprise organization, and one entry from a chat message's `generated_files` array in the Compliance API.

**Step 1: download.** The path uses `generated-files`. An ID from the `files` array uses `files` in that position.

```python
import base64, hashlib, os, requests

file_id = "claude_gen_file_01TbR8wAcCeFhJkLnPqStUvX"
url = ("https://api.anthropic.com/v1/compliance/apps/chats/"
       f"generated-files/{file_id}/content")
headers = {
    "x-api-key": os.environ["ANTHROPIC_COMPLIANCE_ACCESS_KEY"],
    "anthropic-version": "2026-10-21",
}
digest = hashlib.md5()
with requests.get(url, headers=headers, stream=True) as r:
    r.raise_for_status()
    with open("download.bin", "wb") as out:
        for chunk in r.iter_content(65536):
            out.write(chunk)
            digest.update(chunk)

print(base64.b64encode(digest.digest()).decode())
```

**Step 2: repeat with an ID from `files`.** The file content response is binary and always has `Transfer-Encoding: chunked`. Compare the printed value with its `Content-MD5` header, the base64-encoded (RFC 1864) MD5 of the served bytes. Its `Content-Type` is the MIME type recorded for the stored content. The `size_bytes` and `md5` fields also describe what claude.ai stored, so check them against the download and not against the user's upload.

**Step 3: think about the name.** The script writes to a fixed path on purpose. A real name would come from the `filename` field or from decoding `filename*` in `Content-Disposition`, the RFC 5987 form used for all names, which curl's `-J` ignores. Such a name is untrusted. Strip it to its base name, permit only characters safe on your filesystem, and reject a leading `-` or `.`.

**Question.** Why is this loop wrong for an artifact? *Answer:* the artifact content endpoint returns JSON with `content`, `title` and `artifact_type`. Get artifact metadata computes `size_bytes` and `md5` over the UTF-8 encoding of the version's text, so hash the `content` value, not the body.